A group that writes its own announcement text in the Admin Console for Claude Desktop on 3P does not start from blank settings. If the organization's message is configured as a `modal` dialog, for example, the group's message is a dialog too until the group picks a `placement`. The `id`, which governs when closed messages reappear, carries over in the same way unless the group supplies one. This inheritance is part of the `organizationAnnouncement` key, available since version 5.1231.0.